**Q: Do I have to compile rust-analyzer myself if I skip rustup and package managers when setting up Claude Code's rust-analyzer-lsp plugin?**

Compiling isn't required, because a manual download is one of the documented options. The README for rust-analyzer-lsp, the Rust language server plugin for Claude Code in Anthropic's anthropics/claude-plugins-official repository, says to download pre-built binaries from the releases page of the rust-lang/rust-analyzer repository on GitHub. That page is at https://github.com/rust-lang/rust-analyzer/releases. Pre-built means the executables come already compiled. The manual download appears alongside the other listed methods: rustup, which is the recommended one, Homebrew on macOS, and the Ubuntu/Debian and Arch Linux package managers.